Claude Opus 5.5 versus Claude Sonnet 5.5 has two answers on DeepResearch Bench II, depending on how stopped attempts are treated. Anthropic ran Opus 5.5 at `medium` effort and Sonnet 5.5 at `high` on November 3, 2026. On the 44 research tasks that every setting answered and the judge fully graded, Opus 5.5 was ahead by 2.4 points (95% interval 1.0 to 3.8). Across all 50 tasks, scoring refused or stopped attempts as 0, Opus 5.5 got 54.6% and Sonnet 5.5 got 56.8%, a difference of -2.2 (-7.6 to 3.2).